**My judge grades from 1 to 5. I assumed float and judge metrics in a hillclimb report are normalized to 0–1 by default, so do I need to configure anything?**

You do, and the default differs from what you assumed. In the hillclimb/v2 `state.json` schema, a `Metric` (one grading criterion) has an optional `scale` field, the upper bound of the raw score range. It defaults to 1 only for `"binary"` metrics. For `"float"` and `"judge"` metrics the default is 10. Any other range needs an explicit value, such as 5 or 100:

```json
[
  { "id": "tone", "kind": "judge", "scale": 5 },
  { "id": "coverage", "kind": "float", "scale": 100 }
]
```

A float metric whose scores top out at 1 also needs `"scale": 1` written out.